Developers who have already split material into blocks for Claude's Citations feature will recognize the approach when they move to search results in the Claude API. With custom content documents, a citation points to a range of text blocks by index. RAG (Retrieval-Augmented Generation) applications get that same model when they send retrieved passages with a source and title: smaller blocks yield finer citation boundaries, and a single combined block is returned in full on every citation. The content block type that applies this shared model to retrieved passages is `search_result`.